**We configure our JVM apps with system properties. Does the Anthropic Java SDK read those, and what if one is blank?**

Yes, two of them. In the Anthropic Java SDK v3 (API version `2026-10-21`), `fromEnv()` treats the `anthropic.apiKey` and `anthropic.authToken` system properties as part of the environment. They come into play when no credential is set on the builder.

A blank value counts as unset, whether it appears in a system property or in an environment variable such as `ANTHROPIC_API_KEY` or `ANTHROPIC_AUTH_TOKEN`. `fromEnv()` passes over it and keeps looking for a credential. This differs from v2, where `fromEnv()` accepted the empty value and used it as the key or token.